**The server that an allowlist author won't see in `/mcp`**

A platform administrator is writing a `PreToolUse` hook that allowlists the MCP (Model Context Protocol) tools Claude Code may call. She builds her list from what `/mcp` displays on a developer's machine running WebStorm.

That list misses one server. When the Claude Code JetBrains plugin is active, it runs a local MCP server named `ide`, and the Claude Code CLI connects to it automatically. Through it, the CLI opens diffs in the IDE's native diff viewer, reads the current selection for `@`-mentions, and lets Claude read inspection diagnostics.

The server is hidden from `/mcp` because there is nothing to configure. Organizations that allowlist MCP tools with a `PreToolUse` hook still need to know it exists. Hooks see its one model-visible tool under this name:

```text
mcp__ide__getDiagnostics
```